**Putting a number in the research budget**

Grants administrator Helen Mbeki is filling in a spreadsheet for a drug discovery team at a university. The principal investigator says Anthropic may cover their Claude usage, and Helen has left two cells blank: how much, and for how long.

For a successful application, Anthropic's AI for Science Program applies up to $20,000 in API credits to the applicant's account for a 6-month period. The $20,000 figure is a ceiling, so an award can be smaller, and the support arrives as credits on the account. Those credits are for API use with the standard Claude model suite and do not apply to the Claude web app.

Helen can record the line as "up to $20,000 in API credits, 6 months, pending approval," since the team receives credits only if Anthropic approves its application.